`run_tools_eagerly` / `runToolsEagerly` lets a complete tool call run before the stop arrives, so a call from a Claude API response that later proves failed, such as `schema_enforcement_failed` on Claude Opus 5.6 or Claude Sonnet 5.6, may already have executed. Incomplete calls have their own routes in current SDK releases. `generate_tool_call_response()` / `generateToolResponse()` runs a `tool_use` block with incomplete input, and adding that turn through `pushMessages()` or `setMessagesParams()` does the same. An SDK update leaves these paths in the tool runner (beta) open.